Elena has just moved her design work to a fresh Linux desktop. She copies a screenshot of a misaligned button, switches to Claude Code and presses Ctrl+V, but the image doesn't come through from the clipboard. Her fallback is describing the layout bug in words.

The fix may be a missing package, and Claude Code can tell her which one. Version 2.1.332, released on November 25, 2026, improved the Ctrl+V message on Linux: when images can't be read from the clipboard, the message names the package to install, either `wl-clipboard` or `xclip`.

Elena should read the message, install the package it names, and try the paste again. The improvement was specific to Linux. If her message names no package, `claude --version` shows whether she is on a release before 2.1.332.